**Onboarding memo: the opening moves of our test agent (Claude async tools)**

Our coding agent runs on `claude-opus-5-6` through the Claude Messages API, and its test tool takes minutes. We use async tools, which let us answer a slow custom tool call immediately and send the outcome afterward. The feature requires Claude Opus 4.8 or a newer model and has no beta header of its own.

Start with the `tools` array:

```json
[
  {
    "name": "run_tests",
    "description": "Run the test suite of one package. A run takes minutes.",
    "input_schema": { "type": "object", "properties": { "package": { "type": "string" } }, "required": ["package"] }
  },
  { "type": "wait_20261101", "name": "wait" }
]
```

You won't find an async switch in `run_tests`. It is a standard custom tool with a name, a description and a schema that requires one string, `package`. The entry beside it is the wait tool, and `type` and `name` are its whole declaration.

When the model asks for a test run, we receive a block like this:

```json
{ "type": "tool_use", "id": "toolu_01", "name": "run_tests", "input": { "package": "api" } }
```

We start the job and reply without delay in a `user` message:

```json
{ "type": "tool_result", "tool_use_id": "toolu_01", "content": "Started job 12. The tests are still running.", "status": "running" }
```

If `claude-opus-5-6` has nothing else to do or say until a result arrives, it calls the wait tool. That call is an ordinary `tool_use` block named `wait` with an ID of its own, and text for the user can accompany it:

```json
{ "role": "assistant", "content": [
  { "type": "text", "text": "The tests are running." },
  { "type": "tool_use", "id": "toolu_02", "name": "wait", "input": {} }
] }
```

The model may instead call another tool or end its turn. We write the loop ourselves, because the SDK's tool runner doesn't support async tools.